**Q: My cloud instance has a public IP. Since srt blocks names that resolve to the host's own addresses, that public IP is covered automatically, correct?**

Not if the address reaches the instance through 1:1 NAT. Anthropic Sandbox Runtime (srt) has a resolved-address check that stops allowed hostnames from resolving to denied addresses, and it automatically denies addresses assigned to the host's own network interfaces. Addresses that reach the host without being assigned to it are not covered. That group includes a cloud instance's 1:1-NAT public address, a router port-forward, and a container or VM host-gateway alias.

To close those paths, list the addresses yourself in `network.deniedResolvedAddresses`, which accepts extra IP addresses and CIDR ranges.